**Can I control Claude Platform on AWS permissions per workspace and per action, say real-time calls allowed and batches blocked, or am I limited to presets?**

You aren't limited to presets. AWS supplies managed policies for common access patterns, and a custom policy in standard IAM syntax can grant or deny individual actions on particular workspaces. Actions live in the `aws-external-anthropic` namespace. You would allow `aws-external-anthropic:CreateInference` and add this statement to block batch processing:

```json
{
  "Effect": "Deny",
  "Action": [
    "aws-external-anthropic:CreateBatchInference",
    "aws-external-anthropic:GetBatchInference",
    "aws-external-anthropic:ListBatchInferences"
  ],
  "Resource": "*"
}
```

A custom policy carries one extra duty: it must grant `sts:GetWebIdentityToken` and `sts:TagGetWebIdentityToken`. Omit either and requests fail with a 403 `permission_error` whose message names the denied action, even though the `aws-external-anthropic` actions are allowed.